An amateur football league's fixture planner has a rewritten system prompt, twice as long and with new rules for venue clashes. The reasoning depth in its Claude API requests was chosen under the old prompt, and the volunteer developer wonders whether the choice still stands.

That choice came from an effort sweep, a replay of sample requests at each `output_config.effort` level on a model that exposes an effort parameter. The resulting curve of pass rate and cost is per-workload and per-model. Three events call for a new sweep: a model migration, a major prompt change, and a workload shift. This rewrite is the second kind.

Repeating is simple when the sample requests and the outcome check were kept where the original report says they live. He reruns them at each level. After a model migration, the sweep would start from the new model's own default effort.